**The 18-hour sign-in limit for Remote Control**

Eighteen hours is the maximum age of a sign-in that can still interact with a Claude Code Remote Control session, unless claude.ai accepts a device-bound sign-in (one that a browser ties to a key on the computer). A fresh sign-in isn't enough alone. The specific browser, phone, or desktop app must also hold its own enrolled credential, so a laptop browser and a phone enroll separately. Both rules take effect when Trusted Devices is turned on.